**Project instructions or the task can change pull request and branch behavior**

Project instructions, the brief that every new thread in a Claude Code project starts from, can change when threads open pull requests and which branch they start from. The same direction can go in the task itself. One example is telling threads to open a pull request only when you ask. Threads are the sessions that do a project's tasks. Projects are in public beta on Pro, Max, Ultra, Team, and Enterprise plans.